For paused agents, `dispatcher.retentionDays` should remain at `0` beyond the upgrade itself. This concerns Kubernetes deployments of self-hosted Claude Managed Agents that are coming from 0.17.0 or earlier. The value is first set to `0` on the old release, since those releases can delete files that a session still needs when it's higher. If any agent has been paused, keep the `0` in place until that agent's sessions have run again.